**If my client only sees `encrypted_content`, isn't the executor caching an opaque blob?**

*I figured encrypted advisor results would hurt my cache hits compared with readable ones.*

They won't. The advisor tool (beta, Messages API) can return its result to your client as `text` or as `encrypted_content`, but that difference concerns only what your client receives. The prompt of the executor, the main model that acts on the advice, always contains the plaintext advice.

Executor-side prompt caching is therefore identical for both result variants. The `advisor_tool_result` block is cacheable like any other content block, and a `cache_control` breakpoint placed after it hits in a later request whichever variant came back.